**Q: I'm about to connect the Automation Anywhere Code plugin to our tenant. Am I right that setup happens once per machine? And what details should I have ready?**

A: Yes, it's once per machine. The plugin's `onboarding` skill is described in the Claude marketplace as a guided, one-time-per-machine setup. Its purpose is to connect the plugin's `build` skill, which creates solutions through the Control Room API, to a real Automation Anywhere Control Room tenant. Have three details ready, because the skill collects them: the Control Room URL, your username and the API key. After collecting those values, `onboarding` validates them.